Workspace creation is the opening step of turning on Enterprise Frontier Safeguards (EFS, beta) on Claude Models on Google Cloud (Anthropic managed). Make a new one at platform.claude.com/settings/workspaces, however many you already have; the Default Workspace can't use EFS. When the EFS card is selectable there, choose it along with your bucket under both storage settings and your key, if any. When it isn't, and your organization has no Legacy Zero Data Retention (ZDR) arrangement, create the workspace, make those selections on the Data retention page, and save once at the end.